A wrapper script that finds an entire shell command in `$1`, quoted for the shell as one string, has to re-evaluate that string to run it. Claude Code uses this calling convention for the shell commands Claude runs on a user's behalf, including Bash tool calls, hooks and stdio MCP server start commands. The convention belongs to `CLAUDE_CODE_SHELL_PREFIX`. It differs from that of `CLAUDE_CODE_PROCESS_WRAPPER`, whose launcher gets separate argv tokens.